**Optional settings on the `web_fetch_20250910` tool**

Domain lists, numeric limits and a citation switch are all available on one web fetch definition in the beta Messages API (`POST /v1/messages`). The string arrays are `allowed_domains` and `blocked_domains`, the numbers are `max_uses` and `max_content_tokens`, and `citations` holds an `enabled` boolean. Also optional are `url_sources`, `allowed_callers`, `cache_control`, `defer_loading` and `strict`.

```json
{"type": "web_fetch_20250910", "name": "web_fetch", "allowed_domains": ["example.com"], "max_uses": 3}
```

This definition, named `"web_fetch"`, is the `BetaWebFetchTool20250910` object.